Restarting a refused Claude answer can mean regenerating text and paying for server tools a second time. Both are avoidable if the refusal's `stop_details` shows `fallback_has_prefill_claim` as `true`. Build a single assistant message from the refused `content`, omit tool calls lacking a result, then strip whitespace from the end, and place the message last in `messages`. This is continuing a partial response with fallback credit, a Messages API beta (`fallback-credit-2026-07-01`). When server tools have run and that flag is `true`, the token works only on a retry that continues.